Progress updates, Claude's short user-facing notes between tool calls, fit three situations. The first is an agent interface that falls silent during long runs of tool calls. The second is a design that calls for a status line at each step without any reasoning on screen. The third is a model switch after which the notes between tool calls no longer appear as text. The display setting is in beta on the Messages API for select models, including Claude Fable 5.2 and Claude Opus 5.6.